Disabling thinking for the current request does not exempt older thinking blocks from verification on Claude Haiku 5.5. Two remedies exist, since `drop_block` mode can't be used while thinking is disabled. One is to only ever append to the history. The other, when an earlier turn has to change, is to remove the thinking blocks from that turn and from every turn after it. The verification involved is the Claude API's prefix check, and in testing, an edited history with thinking disabled and only the beta header came back listing `thinking_mismatch_allowed`.